Covering all of a team's pull requests without anyone typing `/ship` in Claude Code is done at the repository level. A policy file on a connected repository's default branch is what starts Claude Approvals, though an admin is able to switch it off. Code Review and PR Steward, by contrast, need an admin to enable them repository by repository. Together these steps turn on Anthropic's Claude Ship for a whole repository.